**Q: I write a lot of documents in Google Docs. Is there a Claude plugin that covers things like briefs, SOPs and meeting notes all in one place?**

Yes. Google Docs Skills - Automations.app is a plugin in the Claude marketplace, made by Automations.app, and it contains 12 Google Docs skills. Its listing says the skills cover briefs, SOPs, templates, meeting notes, client reports, tabs, review, sharing, accessibility, and read-only Docs API planning. Among the individual skills are google-docs-brief-builder, which turns rough notes into a project brief, and google-docs-meeting-decisions, which extracts decisions, proposals and follow-up actions from meeting notes. The listing has an "Add to Claude" button.